**`slack.workspace_id` when listing channels**

`slack.workspace_id` on a workspace object in the Claude Tag API (beta, Claude Enterprise only) holds Slack's own ID for that workspace, a value like `T01ABCD2EFG`. It is the ID to send to List Slack Channels; the workspace's `slws_` ID is the wrong one for that call. SDK spellings differ: `slack.workspaceId` in Java, `slack.workspaceID` in PHP, and `Slack.WorkspaceID` in C# and Go.